**Briefing: jobs, social posts and watches in the Crustdata plugin**

*What it is.* Crustdata is a plugin for Claude that centers on people search and company search. According to its Claude marketplace listing, those searches run over 1B+ profiles and 60M+ companies, and the plugin adds job postings, contact enrichment and job-change data. Users work with all of these by asking Claude.

*Hiring signals.* Crustdata offers two ways to look at job postings. It can search job listings by company, title, location and posting date, or it can pull the live openings at one company. The plugin's job tools are `crustdata_job_search` and `crustdata_job_search_live`.

*Social posts.* Four tools deal with posts on social platforms: `crustdata_social_post_search`, `crustdata_social_posts_by_keyword_v2`, `crustdata_social_posts_v2` and `crustdata_get_twitter_posts`.

*The open web.* In addition to searching social posts, the plugin can run web searches and read web pages.

*Watches.* A watch is something that the user sets up so that new matches are sent on to a destination. Three destinations are offered: a webhook, Slack and Google Chat. A team that works in Slack, for example, can have new matches delivered there.